**`fork()` copies, `params` lets you edit**

`thread.fork()` and `thread.params` (Python names) are the Claude SDK message thread helper's two sources for a second thread. Message threads are a beta Messages API feature (header `message-threads-2026-08-12`) that holds a conversation on the server for a short time. A fork duplicates the conversation, the fields and the request options unchanged. The params are values that you can modify and then hand to the method that creates a helper. Only the params let you cut later turns. They are also the right choice for removing thinking blocks when `system` or `tools` changes on a model with preserved thinking.